Zocks, an AI assistant for financial advisors, builds a single client profile out of what clients tell their advisors, according to its Claude Marketplace listing. The whole firm can act on that profile. The listing says Zocks then puts it to three uses: finding growth opportunities and service gaps across the book (the firm's set of clients), flagging life events for outreach, and keeping CRMs, plans, and follow-ups current automatically.